# Worked Example: Inheriting an Unknown Dashboard

Suppose that an analyst takes over a dashboard built on a warehouse that she has never queried. She has installed the Data Analyst plugin from Anthropic's knowledge-work-plugins repository and connected the warehouse. Her situation matches the case for which the plugin's `/explore-data` skill is suggested: a first encounter with a new dataset, where an overview is useful before any specific query is written.

**Choosing where to start.** For an unfamiliar data environment, the skill tells Claude to begin with the "output" tables, meaning those that reports or dashboards consume. The table behind her dashboard is therefore the starting point.

**Following the lineage.** Lineage is the chain of dependencies between tables, and the skill maps it in five steps, of which finding the output tables is the first. The second step traces upstream to the tables that feed the dashboard table. The third sorts what has been found into raw, staging and mart layers. The fourth maps the transformation chain that leads from raw data to the analytical tables. The fifth notes where along that chain data is enriched, filtered or aggregated.

**Reading the profile.** Suppose that the profile of the dashboard table flags a column because one value appears with suspiciously high frequency. The analyst does not assume an error, because the skill describes its quality flags as heuristic and says that not every one marks a real problem. She does not ignore the flag either, since the skill also says that each deserves a quick look. She checks the column briefly and then writes her first targeted query.